An IT administrator evaluates an agent that resets accounts. One model looked up the user first and checked permissions second, the reverse of her reference solution, and it was marked wrong even though the account ended up correctly reset.

The audit checklist in Anthropic's eval-audit-and-sweep skill says a grader should judge outcomes, not paths. A scoring rule that demands an exact tool-call sequence, a specific phrasing or a particular intermediate step will fail a model that solved the problem by another valid route. The preferred approach is to check that the answer is correct and appropriately grounded, for instance that the right source was consulted, without dictating the whole trajectory. During an audit, Claude reads the grader to see whether it rewards reaching the right answer or following one particular route.